**My understanding is that `recording.deleted` is what Zoom sends when someone moves a recording to the trash. Correct?**

No, moving a recording to trash triggers `recording.trashed`. The Zoom plugin for Claude, a partner-built plugin in Anthropic's knowledge-work-plugins repository, has a WebSockets event reference that lists three separate events for removal and restoration. `recording.trashed` fires when a recording is moved to trash, `recording.deleted` fires when a recording is permanently deleted, and `recording.recovered` fires when a recording is restored from trash. If your app keeps its own list of recordings, treat the first as reversible, because a `recording.recovered` event can follow it, and treat `recording.deleted` as the permanent removal.